The team running a farm-equipment marketplace learned from a dealer that the morning inventory digest had been missing for three days. The digest comes from an agent on the team's self-hosted Claude Managed Agents server, and the developer now checks by hand each morning that it fired.

An alert rule included with the release can replace the manual check. The digest is a scheduled deployment, an agent run at set times, and the rule alerts when a scheduled run starts no session. Setup has two steps:

1. Send the server's metrics to Prometheus.
2. Load the `CMAScheduledRunsMissed` rule from `monitoring/prometheus-alerts.yaml` in the release's archive.

When the alert fires, the developer looks for `deployment_id` in the server's log to find which scheduled deployment is affected. The alert concerns runs that never start a session. Whether a started agent finished its work is confirmed separately, by reading the session history.